**Q: I'm contributing to anthropic-sdk-csharp and my new code has an error path. Should I define a new exception class, throw a standard .NET one, or what?**

Reuse what exists. The CLAUDE.md guide for the Anthropic C# SDK gives three rules for new code:

1. It reuses the existing exception types rather than adding types or throwing BCL (base class library) exceptions for SDK conditions. For example, `AnthropicInvalidDataException` covers data that doesn't fit the models, and plain `AnthropicException` covers client-side configuration problems.
2. It keeps the original exception as `InnerException`.
3. It leaves HTTP-status mapping to `AnthropicExceptionFactory`, which picks the concrete exception subclass by status.

Standard types still apply in the deliberate cases outside the `AnthropicException` family, such as `ArgumentNullException`/`ArgumentException` for argument errors at public entry points.